**Q: Checking my notes: for a Zoom Phone site's customized outbound caller ID numbers, add and remove use `site_customized_number`, but listing uses `list_site_customized_number`. Correct?**

Yes, that matches the granular OAuth scopes reference in the Zoom plugin from Anthropic's `knowledge-work-plugins` repository. Adding customized outbound caller ID phone numbers to a site takes `phone:write:site_customized_number`, removing them takes `phone:delete:site_customized_number`, and listing them takes `phone:read:list_site_customized_number`. Each of the three is listed only with an `:admin` or `:master` suffix, as is true of every endpoint in the Zoom Phone Sites group. The full set looks like this:

```
phone:write:site_customized_number:admin
phone:write:site_customized_number:master
phone:delete:site_customized_number:admin
phone:delete:site_customized_number:master
phone:read:list_site_customized_number:admin
phone:read:list_site_customized_number:master
```